Checking for conflicts stays with the practitioner or the firm when client matters are organized through Anthropic's AI Governance plugin in the claude-for-legal repository. The intake interview for a new matter records what the user declares and is not a conflicts check. Retention policy is likewise left outside the tool, since a closed matter is moved to an archive and is not deleted. Both limits are stated by the ai-governance-legal matter-workspace skill in its list of what it does not do.